Each test script for a hostel's guest-message translator has the Claude API key pasted at the top, and the developer edits all of them whenever the key changes. An environment variable removes the copies.

In a shell, one line makes the key available:

```bash
export ANTHROPIC_API_KEY="sk-ant-..."
```

The Anthropic SDK and the `ant` CLI read `ANTHROPIC_API_KEY` automatically, so scripts launched from that shell need no key in their code. A cURL call can refer to it with `-H "x-api-key: $ANTHROPIC_API_KEY"`.

The line lasts for the current shell session only. A second terminal opened later doesn't have the variable until the command is run there too. Setting it for every new shell takes separate setup, and so does setting it on Windows. While the variable is set, a sign-in made with `ant auth login` is not used automatically.